Long conversations used to cause a prompt or a failure on every tool call once they exceeded what Claude Code's client-side safety classifier could review. Claude Code 2.1.288 responds by compacting the conversation. In that version the classifier also uses Claude Sonnet 5 when `ANTHROPIC_DEFAULT_SONNET_MODEL` is pinned to Claude Sonnet 5.5 or Opus 5.5, because it disregards such a pin. Both changes belong to auto mode.